A clinical operations lead is building a launch calendar for two device studies, one higher risk and one lower, and needs to know which approvals come before the first patient in each.

According to the clinical-trial-protocol skill in Anthropic's anthropics/healthcare repository, the order depends on the risk category. Its guidance for protocol Section 10.6, covering devices under 21 CFR 812, gives two sequences. A Significant Risk (SR) device study first submits an investigational device exemption (IDE) to the FDA, which has a 30-day review. Approval from the institutional review board (IRB) follows, and then the study begins. A Non-Significant Risk (NSR) device study begins after IRB approval with an NSR determination. Her calendar therefore needs the 30-day FDA review only for the SR study. The skill's README says its protocols do not substitute for FDA Pre-Submission meetings.